**Keeping Claude away from a tool in Claude Code: everywhere or for one skill**

If a tool should be off limits for every skill and every prompt, add a deny rule to your Claude Code permission settings. If it should be blocked only while one skill is active, the skill's own frontmatter handles it. The block then lasts from invocation to the end of that turn, or, when the skill has `context: fork`, it governs the calls of the forked subagent that runs the skill. The field that takes this list of tools is `disallowed-tools`.